**Budget review is next week and I've been told to shrink our Claude API bill. I really don't want to drop our most capable model. Is there a middle road?**

Yes: use a multimodel strategy. Instead of sending every request to a frontier model (a model from the most capable tier), your application pairs it with a lower-cost Claude model and arranges the work so that most tokens are billed at the lower rate. The frontier model stays in the system, but it stops being the one that processes the bulk of your traffic. Two arrangements are common on Claude Platform: an executor that escalates hard decisions to an advisor, and an orchestrator that delegates bulk work to lower-cost workers. Anthropic's guide "Optimizing for cost and intelligence" covers both, with measured examples and implementation options.